A game studio's tools programmer runs a recurring review that continues its earlier conversation. A teammate added a new module on Tuesday, and Wednesday's review never mentioned it.

A resumed Claude Agent SDK session starts with everything the agent read before already loaded. The agent can therefore answer from those files and never notice a new one. The Claude Cookbook recipe "Build a scheduled repository reviewer" (Python) prevents this by making the follow-up prompt's first instruction a fresh listing: "List the repository's files again, then read the source files as they stand now." The follow-up passes the first run's `session_id` and uses the follow-up schema:

```python
second = await run_review(
    repo=REPO_DIR,
    label="run-2",
    prompt=FOLLOW_UP_PROMPT,
    schema=FOLLOW_UP_REVIEW_SCHEMA,
    max_turns=FOLLOW_UP_MAX_TURNS,
    resume_session_id=first.session_id,
)
```

The recipe's `run_review` runner hands `resume_session_id` to `ClaudeAgentOptions` as `resume`. The programmer adds the re-listing sentence to his own follow-up prompt.